Picture an eval example in which a Claude app receives a question, calls a tool and then answers. Rendered properly, the system prompt can be folded away as a card, the question and the answer sit in separate user and assistant bubbles, and the tool call and its result each occupy their own card. That layout identifies a correctly formatted trace in the Transcripts tab of the claude-api skill's full eval viewer.